**A quick test for choosing an MCP resource or an MCP prompt**

*Q: Resources and prompts both look like text that a person picks from a menu. How do I tell which one my text should be?*

Ask whether the text is the whole message. If it is, make it an MCP prompt, which is a saved message. If it goes along with a message the person writes, make it an MCP resource, which is attachable data. On a room booking server, "Book a room for our team meeting next Monday at 10 a.m." is complete as it stands, so it's a prompt. A workshop agenda accompanies whatever instruction a staff member types, such as "Book a room for each session," so it's a resource.